While reconciling monthly costs, Sam, a controller at a software firm, needs to learn when usage credit billing was switched on and whether anyone claimed promotional credit. Searching old email has turned up nothing.

Two activity types in the Claude Compliance API cover these events. `extra_usage_billing_enabled` records that usage credit billing was enabled for an organization, and `extra_usage_credit_granted` records that a promotional usage credit grant was claimed. Both can be requested together through the `activity_types[]` filter:

```
GET /v1/compliance/activities?activity_types[]=extra_usage_billing_enabled&activity_types[]=extra_usage_credit_granted
```

That filter cannot be combined with `exclude_activity_types[]`. Each activity has an `actor` plus optional `id`, `created_at`, `organization_id` and `organization_uuid`, which give Sam the who, the when and the organization. Results are paginated, so Sam continues until `has_more` is `false`.